# Vocabulary Map: Sorting Claude Platform Terms into Three Groups

Newcomers to the Claude API meet many terms at once. Sorting them by kind shows where each one is explained.

## Messages API patterns

The Messages API is what a program calls to send Claude messages and get a response, as in this Ruby SDK request:

```ruby
require "anthropic"

client = Anthropic::Client.new

message = client.messages.create(
  model: Anthropic::Model::CLAUDE_OPUS_5_6,
  max_tokens: 1000,
  messages: [
    {
      role: "user",
      content: "What should I search for to find the latest developments in renewable energy?"
    }
  ]
)
```

That request is a single question. *Stop reasons*, *system prompts* and *multi-turn conversations* belong to this group: they are core patterns for working with the Messages API beyond one exchange of this kind.

## Capabilities

*Context management*, *tools* and *structured outputs* are things Claude can do on Claude Platform. All three appear in the Features overview, and the list there continues past them.

## Ways to reach the API

Two families of terms describe how code connects.

| Term | Kind |
|---|---|
| Python, TypeScript and C# SDKs | Client libraries, with reference documentation; other languages have them too |
| CLI sign-in | Authentication method |
| API key | Authentication method |
| App Attest | Authentication method |
| Workload Identity Federation | Authentication method |

A *client SDK* is the library that a program imports, such as the `anthropic` package installed for Ruby with `bundle add anthropic`. The four authentication methods are alternatives to weigh against each other, and the Authentication documentation compares them. Two defaults narrow the choice: `ant auth login` is recommended for local development, and Workload Identity Federation suits code in CI or on a server with an identity provider.